**Q: I'm following Anthropic's mcp-builder skill to write my first MCP server. Before I start on individual tools, what shared plumbing does it want in place?**

Four shared utilities. The mcp-builder skill, in Anthropic's anthropics/skills GitHub repository, guides Claude through building MCP (Model Context Protocol) servers, which let LLMs interact with external services through tools. In Phase 2 (Implementation), the step titled "Implement Core Infrastructure" tells Claude to create:

- an API client with authentication
- error handling helpers
- response formatting, in JSON or Markdown
- pagination support

This step is numbered 2.2. It sits after project structure setup (2.1) and before the tools themselves are implemented (2.3).